**If I pass `--output-format json` when dispatching to a self-hosted environment, can my script always count on getting JSON back?**

No. In Claude Code v2.1.224 or later, `claude -p "<prompt>" --environment <environment-id> --output-format json` has three outcomes:

* The session is created, and it prints one JSON line such as `{"ok":true,"session_id":"session_...","title":"...","url":"...","pool_id":"..."}`.
* Session creation fails, and it prints `{"ok":false,"error":"..."}` and exits with status 1.
* An earlier error occurs, such as cloud sessions being unavailable for your organization or a missing prompt. Some of these errors go to stderr with no JSON line, and the command exits with status 1.

Your script should handle a status of 1 with no JSON to parse. Self-hosted environments are in public beta on Team and Enterprise plans.